A developer at a homeware retailer wants an assistant that can help staff tidy product pages, and she is looking through Anthropic's GitHub repository anthropics/commerce-agents for the part that handles this. The answer is the catalog-listings skill, at `merchant-agent/skills/catalog-listings/SKILL.md`. It belongs to the merchant agent, the Claude-based agent that a business's staff use to run the back office.

Its description covers creating and improving listing content: titles, descriptions, attribute completeness, categorization fixes, image callouts written as text, edits from material the operator supplies, and content-quality audits and bulk fixes across many listings. The description also sets a boundary: "Not needed for questions about how a listing is performing." If her staff ask how well a product page is doing, that request falls outside this skill.